Site supervisors at a construction firm want to send a photo of a wall together with the project's whole specification binder and ask whether the work matches. The binder's text export runs to 1.8 million characters, and the developer has been running photos through a separate captioning step.

Claude Sonnet 5.5 accepts text and images as input, so the photo can be sent as is. Its output is text, which means a written answer and no marked-up picture.

The context window is 1M tokens. On the current tokenizer, introduced with Claude Opus 4.7, that is roughly 2.5M Unicode characters or 555k words, so the binder falls within the estimate. An older rule of thumb would overstate the room: about 750k words in 1M tokens applies to models from before that tokenizer.